**I wrote a little script for my Claude Code status line and it looks awful when I resize the window. I assumed the script has no way of knowing how wide the terminal is. Is that right?**

That belief is out of date. Starting with Claude Code 2.1.153, status line commands are given two environment variables, `COLUMNS` and `LINES`. They were added so that a status line script can size its output to the width of the terminal. Your script can read `COLUMNS` from its environment and trim or lay out its text to fit.